Mem0 for Claude is a cloud-hosted integration. Its page on the Claude marketplace, at claude.com/marketplace/plugins/mem0, states the deployment model in a few words: "Cloud-hosted, no local install." Someone who connects Mem0 in order to give a Claude agent persistent memory across sessions does not have to install it on their own machine.